`disabled` turns thinking off for Claude Opus 5 and Claude Haiku 5.5, while Claude Sonnet 5.5 uses `between_tools`. All three models allow this only at `high` effort or lower. The feature is stable, and the rule is identical, on the Claude API, Amazon Bedrock, Amazon Bedrock (bedrock-runtime), Claude Platform on AWS, Claude Models on Google Cloud (both Anthropic managed and Google managed) and Microsoft Foundry.